Yuki is automating Claude Code and wants a scripted follow-up to keep planning where a session stopped. Her `claude -p --continue` run on a session that ended in plan mode comes up in a different mode. With `claude -p --continue` or `claude -p --resume`, on Claude Code v2.1.246 or later, plan mode returns only when every item holds:

- `--permission-prompt-tool` is passed and `--permission-prompts none` isn't, so Claude Code can present the plan for approval.
- `permissions.denyInsteadOfPrompting` isn't on.
- Neither `--permission-mode` nor `--dangerously-skip-permissions` is passed.
- `--fork-session` isn't passed.
- The run isn't started through channels.
- No deny rule removes the `ExitPlanMode` tool.

Yuki's script lacked `--permission-prompt-tool`. If any condition fails, the run uses the permission mode a new `claude -p` run would start in.